**Spotting a turn that continues after a restart (TypeScript Agent SDK)**

A restart can interrupt a turn, and a later turn can continue it. The TypeScript Agent SDK marks this on particular assistant messages: the ones carrying `user_message_uuid` and `user_message_uuids`, which Claude Code places on a turn's first assistant message when certain conditions are met. In a continued turn, those same `SDKAssistantMessage` objects have one more optional string field, named `resume_reason`.

```typescript
if (message.type === "assistant" && message.resume_reason) {
  console.log(message.user_message_uuid, message.resume_reason);
}
```